Around 90% was the pass threshold Anthropic's data team initially required before an analytics agent could be announced to a business area's stakeholders. The bar applies to each domain's own slice of the eval set, and the domain owner has to wait until it is cleared. Its purpose is to force reference-doc fixes ahead of users seeing wrong answers. The June 3, 2026 article "How Anthropic enables self-service data analytics with Claude" lists this practice as "Gate launches per domain."